**Q: I want a hard spending cap so an agent built on the TypeScript Agent SDK can never go over $5. Is `maxBudgetUsd: 5` enough?**

Not as a guaranteed ceiling. `maxBudgetUsd` is a number in US dollars, and it stops the query when the client-side cost estimate reaches that value. The estimate can pass the value, though, so set it below your true limit to leave headroom.

```typescript
import { query } from "@anthropic-ai/claude-agent-sdk";

for await (const message of query({
  prompt: "Fix the failing tests",
  options: { maxBudgetUsd: 4 },
})) {
  console.log(message);
}
```

The option also counts only the call's own spend. If you resume an earlier session, the totals restored from it don't count toward the limit, so it won't cap a session's lifetime cost across several calls. The default is `undefined`.